The `caller` field identifies which code execution call made a web search in a Claude API response. It appears when the search runs through dynamic filtering, the web search feature in which Claude writes and runs code to filter results before they reach the context window. Each nested `server_tool_use` and `web_search_tool_result` pair then carries `caller`, and the response also contains the code execution tool's result blocks. Dynamic filtering comes with `web_search_20260209` and later tool versions, on Claude 4.6 and later models and Claude Mythos Preview.